Thinking blocks belong to Claude's side of a conversation on the Claude API. When an application builds its history and puts one inside a `user` message, the request is refused with a 400 `invalid_request_error`, and the cure is to restore the block to its original assistant message. The error text that signals this misplacement is:

```text
messages.{i}.content: thinking blocks may only be in `assistant` messages
```